# How to add a second MCP server behind an existing tunnel

A tunnel proxy already serves `wiki`, and a ticketing MCP server is to join it. The new server listens at `203.0.113.10:9000`, an address outside the RFC1918 private ranges, and answers on the path `/mcp`. These steps apply to MCP tunnels on Claude Platform, which are in research preview.

**Add one key to `routes`.** The field is a flat map of strings (`map[string]string`) from a subdomain or full hostname to an upstream URL. It is never a list.

**Keep `/mcp` out of the value.** An upstream is written as `scheme://host:port` and nothing more, always with its port. Appending the path stops the configuration at load time with `invalid upstream (must be scheme://host:port)`. The path belongs in the incoming request, because the proxy forwards the path and query string untouched.

**Give the server its own hostname.** Routing looks at the hostname alone, so two servers cannot be told apart by path. The proxy tries the complete hostname as a key first. It then drops the `tunnel_domain` suffix (the tunnel's base domain) and tries the remaining subdomain.

**Allow the address.** `upstream.allowed_ips` names the IPv4 CIDR ranges or single addresses that the proxy may reach, and its default is the RFC1918 ranges. The example lists both servers' locations:

```yaml
tunnel_domain: tunnel.example.com
routes:
  wiki: http://10.0.4.12:8080
  tickets: http://203.0.113.10:9000
upstream:
  allowed_ips:
    - 10.0.4.0/24
    - 203.0.113.10
```

The alternative, `upstream.disable_ip_validation`, defaults to `false` and removes upstream IP validation altogether when enabled. It cannot be combined with `allowed_ips`.